# Timeline: how the Anthropic TypeScript SDK ecosystem runner installs a project

The ecosystem tests of the Anthropic SDK for TypeScript (`@anthropic-ai/sdk`) prepare each test project in a temp copy. The sequence explains several rules that project authors must follow.

**Before the run.** The author has pinned every dependency to an exact version and committed the lockfile. The project's `package.json` does not mention `@anthropic-ai/sdk`.

**First install.** The runner does a frozen install from the committed lockfile. Because the SDK is absent from it, the lockfile can never pin a previous SDK build.

**Overrides.** Next, the runner edits the temp copy's `package.json`, overriding the SDK's own dependencies with tarballs made from the copies in the repository's `node_modules`. As a result, each project receives the versions pinned by the root `pnpm-lock.yaml`.

**Second install.** The freshly packed SDK, `../.pack/anthropic-ai-sdk.tgz`, is added on top.

Both installs skip dependency lifecycle scripts through `--ignore-scripts` and its equivalents. A project therefore cannot count on a `postinstall` running. Prebuilt binaries delivered as `optionalDependencies`, such as esbuild, workerd and rolldown, still work.

**Steps.** The project's commands then run in order with `ANTHROPIC_BASE_URL` set to the local mock server and `ANTHROPIC_API_KEY` set to a fixed fake value, so `new Anthropic()` works without options. The value is not a credential, and only the mock server accepts it. A project never references `ANTHROPIC_API_KEY` explicitly. When a bundler `define` or a Worker binding needs a key by name, the code reads the identical value from `ECOSYSTEM_TESTS_FAKE_KEY`.